**My request has no tools at all. A colleague insists `strict: true` has to be on somewhere before Claude will honor a response schema. True?**

That is a misunderstanding. The Claude API's structured outputs consist of two features, and neither is a prerequisite for the other. JSON outputs (`output_config.format`) set the format of Claude's response, and strict tool use (`strict: true` on a tool) guarantees schema validation on tool names and inputs. Three setups are valid: JSON outputs alone, strict tool use alone, or both in one request. Your tool-free request needs only `output_config.format`. If you later add a strict tool to that request, check each returned block's type, because Claude might call the tool first (`tool_use`) or respond with the JSON (`text`).